# Glossary: versioning terms in the Claude API move to 2026-10-21

**API version.** A dated label, such as `2023-06-01` or `2026-10-21`, that names the version of the Claude API a request uses.

**`anthropic-version` header.** The request header that selects the API version when you call the Claude API with no SDK. It travels with the key and content-type headers:

```bash
curl https://api.anthropic.com/v1/messages \
  -H "x-api-key: $ANTHROPIC_API_KEY" \
  -H "anthropic-version: 2026-10-21" \
  -H "content-type: application/json" \
  -d '{
    "model": "claude-opus-5-6",
    "max_tokens": 1024,
    "messages": [{"role": "user", "content": "Hello, Claude"}]
  }'
```

**SDK major version.** The leading number of an Anthropic SDK release, and the number that decides which API version the SDK sends. Requests carry whichever API version was current on the release of that major version. An SDK user therefore adopts `2026-10-21` by installing the first release that uses it, subject to the Bedrock limit below.

**Module path (Go).** The name under which a Go module is installed and imported. Go demands that a module at major version 2 or later end its path in that version. That rule is the reason the `ant` CLI, Anthropic's command-line tool, took the path `github.com/anthropics/anthropic-cli/v2` at version 2.0.0.

**Bedrock limit.** On Amazon Bedrock, `2026-10-21` exists only for Claude 4.7 and later models. Calls to a model numbered 4.6 or lower remain on the API version they use today. SDK users do this by keeping their installed SDK version, and anyone who sets the version directly goes on sending the same value. Those calls can move to `2026-10-21` only after they have been switched to a Claude 4.7 or later model.